Some endpoints in a ski resort's concierge app stream Claude's replies one way and some another, and a developer wants a single function that can tell which kind of object it received. The app runs on version 1.x of the `anthropic` Python SDK, where the two kinds have separate types.

An object from the `client.messages.stream()` helper is an `anthropic.lib.streaming.MessageStream`, or an `AsyncMessageStream` in async code. A raw stream, the kind returned by `create(stream=True)`, is what `anthropic.Stream` describes, and that is the only case where testing for `Stream` is correct.

```python
import anthropic
from anthropic.lib.streaming import MessageStream

def kind(x):
    if isinstance(x, MessageStream):
        return "helper"   # client.messages.stream()
    if isinstance(x, anthropic.Stream):
        return "raw"      # create(stream=True)
```

A test against `Stream` alone misses the helper's objects, because it returns `False` for them on 1.x.